**Data Read and Data Write logs for a CMEK key**

Data Read and Data Write are the two Cloud KMS Data Access audit log types to turn on before setting up customer-managed encryption keys (CMEK) for Claude with Google Cloud KMS. With them on, Cloud Logging records Anthropic's use of the key. Google Cloud leaves them off by default, so someone has to enable them as part of preparing for the setup.